Under `thinking.display: "updates"`, a Claude Messages API response from a supported model such as `claude-sonnet-5-6` puts text only in progress updates, the short notes written between tool calls for the person watching. Thinking blocks that hold reasoning remain empty. The rendering rule follows from that split: show every thinking block that has text. The setting is in beta, so the request also sends the `thinking-display-updates-2026-08-18` beta.